**Where Rust code finds the event types for a Managed Agents session**

A Rust program that talks to a Claude Managed Agents session needs one enum for incoming stream events, another type for outgoing events, types for tool permissions and confirmation decisions, and a parameters type for sending. All of them are imported from one module, `anthropic::types::beta::sessions::events`, and aliases keep the long names short. The calls that use them go through the beta handle that `client.beta().sessions().events()` provides.

```rust
use anthropic::types::beta::sessions::events::{
    BetaManagedAgentsAgentEvaluatedPermission as Permission,
    BetaManagedAgentsEventParams as UserEvent,
    BetaManagedAgentsStreamSessionEvents as Event,
    BetaManagedAgentsUserToolConfirmationResult as Decision,
    EventSendParams,
};

let events = client.beta().sessions().events();
```